# Appending versus rewriting: how far a wait tool repair reaches

Repairs that involve the wait tool in the Claude Messages API differ in how much of an async tools conversation they alter. Three cases show the range.

**Adding a message.** When a `tool_removal` block has withdrawn the wait tool, a new `system` message goes at the end of `messages`, after the last `user` message:

```json
{"role": "system", "content": [{"type": "tool_addition", "tool": {"type": "tool_reference", "name": "wait"}}]}
```

The reference names the wait tool's entry in `tools`, which must remain because `tool_addition` can't define that tool. A message thread takes the block in the continue request that sends the result. Without a thread, later requests keep the message in `messages`.

**Editing a `system` message.** When a `tool_addition` block defined a custom tool named `wait` and displaced the wait tool, appending a reference achieves nothing until that is corrected. The custom tool needs another name in each defining block and in its earlier calls. If Claude never called it, the block can be removed, as the error message suggests. Editing a `system` message that was already sent invalidates the prompt cache from that point, and later thinking blocks can fail the prefix check. On a thread, the conversation is replayed in a new create request.

**Editing `tools`.** Some fixes convert async calls into ordinary calls and also drop the wait tool. Any `tool_addition` or `tool_removal` block that refers to it must then go too, while earlier wait calls and their results can remain. This invalidates the cache from the start; conversion without removing the tool invalidates it from the first edited message on. Both can fail the prefix check when responses have thinking blocks.